Nine tool names start with `list_` in a Claude marketplace connector for U.S. patent litigation. Three mention cases: `list_case_dockets`, `list_entity_cases` and `list_recent_cases`. The remaining six are `list_entity_analytics`, `list_itc_attachments`, `list_law_firm_attorneys`, `list_patent_records`, `list_reports` and `list_bookmarks`. All nine belong to the Ex Parte connector, which is used with an Ex Parte Enterprise account.